# Errata for a team handbook chapter on Claude API data retention

A handbook draft contained five errors about Messages API features. ZDR below means zero data retention, both Legacy ZDR and the beta Enterprise Frontier Safeguards ZDR.

**Draft:** "PDFs are HIPAA eligible however they reach Claude."
**Correction:** PDF support is eligible for ZDR and HIPAA readiness, but the HIPAA eligibility covers PDFs sent inline through the Messages API only. The Files API (`/v1/files`) is eligible for neither arrangement, and it keeps files until they are explicitly deleted or reach their configured expiration.

**Draft:** "Programmatic tool calling retains data for 29 days."
**Correction:** The limit is up to 30 days. The feature uses the `code_execution` tool, is built on code execution containers, and is ineligible for ZDR and HIPAA readiness.

**Draft:** "A feature that stores nothing server-side is HIPAA eligible."
**Correction:** The advisor tool (`advisor`) and the tool search tool (`tool_search`, run by Anthropic) store nothing after the response, and threshold compaction (`context_management`) round-trips its results statelessly through the API response. All three are ZDR eligible, and none is HIPAA eligible.

**Draft:** "Every thinking option has the same rating."
**Correction:** Thinking (the `thinking` parameter) and adaptive thinking qualify for both arrangements. Thinking titles (`display: "titles"`) qualify for ZDR only.

**Draft:** "Anything sent to `/v1/messages` inherits that endpoint's eligibility."
**Correction:** Agent Skills (`skills`, also served at `/v1/skills`) and the MCP connector (`mcp_servers`) appear in `/v1/messages` requests, yet their data is retained according to standard policy and neither is ZDR or HIPAA eligible. MCP tunnels (`/v1/tunnels`), a research preview, fails both tests as well.